**Decision guide: is Anthropic's email contact for authorities the right channel?**

Anthropic, the developer of Claude, keeps one email address specifically for government authorities and regulators. Two questions settle whether a message belongs there.

**Question 1: Who is sending the message?**

If the sender is a government authority or a regulator, continue to the second question. If the sender is anyone else, the address is the wrong destination, because Anthropic handles other types of inquiries through separate mechanisms.

**Question 2: What is the message for?**

The address is set aside for three uses: an authority or regulator looking for a point of contact, an official request for information or documentation, and a governmental submission to remove content. A message from an authority that fits one of these three uses belongs at this address.

**Content removal depends on the sender**

A request to remove content can take either of two routes, and the identity of the requester decides which one applies.

| Requester | Request | Route |
|---|---|---|
| Government authority or regulator | Submission to remove content | The designated email contact for authorities and regulators |
| User | Request for content removal | Anthropic's Illegal Content Reporting mechanisms |

A government body that wants Anthropic to remove content submits the matter by email to the designated contact. A user who wants content removed does not write to that address and goes through Illegal Content Reporting, which is the separate route that Anthropic provides for user removal requests.